Uchenna King, who manages tooling costs at a publisher, switched off extra usage for the whole organization over a quiet month and saved the old cap in a spreadsheet to re-enter later. That backup is not needed. In the Claude API, a spend limit has a read-only `is_enabled` field that reads `false` on the `organization` limit when extra usage is switched off for the organization. The `amount` is kept and applies again once extra usage is switched back on.

For every other limit, such as a member's per-user limit, `is_enabled` is always `true`. Because the field is read-only, it reports the extra usage switch and cannot be written to turn a limit on or off.